**Decision guide: read scopes for Zoom Rooms content**

An integration that only displays Zoom Rooms content calls get and list endpoints. The Zoom plugin for Claude maps those endpoints to granular OAuth scopes, which are per-endpoint permission strings, in the Zoom Rooms Content table of `partner-built/zoom-plugin/skills/oauth/references/granular-scopes.md` in anthropics/knowledge-work-plugins. That table covers the Digital Signage library and the Zoom Rooms background image library. Its scopes all carry the `zoom_rooms:` prefix and take the form `zoom_rooms:<action>:<resource>:<admin|master>`. With the action fixed at `read`, the main choice is among four resources: `digital_signage_library_playlists`, `digital_signage_library_contents`, `background_library_content` and `background_library_folder`.

**Is the app reading playlists?** The scope is `zoom_rooms:read:digital_signage_library_playlists:admin`, also listed with `:master`. It applies to four endpoints: listing Digital Signage library playlists, getting a playlist, getting a playlist's content items and listing a playlist's published rooms.

**Is it reading signage content directly?** The scope is `zoom_rooms:read:digital_signage_library_contents:admin`, again with a `:master` form. It applies to listing Digital Signage content items, getting one content item and getting a content folder. The two signage cases are easy to confuse: a playlist's content items fall under the playlists resource, while "Get Digital Signage content item" falls under the contents resource.

**Is it reading background images?** The scope is `zoom_rooms:read:background_library_content:admin`. Getting background image library content, listing the library's contents and listing the default contents all map to it.

**Is it reading background folders?** Those use the fourth resource, through `zoom_rooms:read:background_library_folder:admin`.

An app that shows playlists beside the default backgrounds answers yes to the first and third questions and touches two scopes.